**We stamp a trace identifier into one of our tool descriptions for debugging. Would a Claude API cost audit care?**

Yes, it belongs in the findings. When a cost profile reads request-building code, it examines the prefix, which is the system prompt plus the tool schemas, and asks two things: how large that prefix is, and whether anything dynamic is interpolated into it. Timestamps and request IDs are the typical cases, and a per-request trace identifier is the same kind of value.

The check covers tool schemas as much as the system prompt, so search both for string formatting that inserts changing values. Write down each one you find, together with the overall size of the prefix.